Before implementation, a protocol drafted by Anthropic's clinical-trial-protocol skill needs approval from an Institutional Review Board (IRB). It also requires a biostatistician to review and validate the sample size, a clinical expert to review all content, FDA feedback through a Pre-Submission or the IND/IDE route (Investigational New Drug or Investigational Device Exemption), and legal/compliance review. These five conditions, together with the statement that the protocol is preliminary, make up the "DRAFT STATUS" disclaimer in the example summary that closes Step 4 of the skill in the anthropics/healthcare healthcare plugin.